**Q: "Managed" sounds like everything has to execute on Anthropic's machines. Can a Claude Managed Agents session run on our own infrastructure?**

It can. In Claude Managed Agents (beta), the place where sessions run is set by the environment, and there are two kinds. One is a cloud sandbox that Anthropic manages. The other is a self-hosted sandbox on infrastructure that you own.

The environment is a separate concept from the agent, which covers the model, system prompt, tools, MCP servers, and skills. A session is a running agent instance within an environment, so for sessions on your own infrastructure you configure a self-hosted environment.